# How to download Message Batch results from the Claude API with curl

These steps fetch the results of a Message Batch, a group of requests handled through the Message Batches API, by calling the Claude API directly at `api.anthropic.com`. The endpoint appears in the beta API reference.

**1. Have the batch ID ready.** The request is a `GET` to `/v1/messages/batches/{message_batch_id}/results`. The string `message_batch_id` identifies the Message Batch and is the only value that goes in the path. The command below reads it from `MESSAGE_BATCH_ID`.

**2. Send the request.** Pass the API key as a bearer token in the `Authorization` header:

```bash
curl https://api.anthropic.com/v1/messages/batches/$MESSAGE_BATCH_ID/results \
    -H 'anthropic-version: 2026-10-21' \
    -H "Authorization: Bearer $ANTHROPIC_API_KEY"
```

**3. Add optional headers if you use them.** The endpoint accepts three headers, and all three are optional:

- `anthropic-version` takes a string. The command above sets it to `2026-10-21`.
- `anthropic-beta` takes an array of AnthropicBeta values.
- `anthropic-workspace-id` takes a string.

**4. Read the stream.** The results arrive as a streamed `.jsonl` file, which means one JSON object on each line. Redirect the output of curl to a file if you want to process it later.

**5. Look up each request by its ID.** Every line includes a `custom_id`. Anthropic does not generate this string: you, the developer, create it for each request, and no two requests in the same Message Batch may share one. Because the value is unique within the batch, it works as the key for finding the request that a line belongs to.